Two teams at an online bookshop work in separate areas of the company's Claude organization, and the operations manager wants an existing account attached to the second team's area too. He also wants to check afterwards which areas the account is tied to. Those areas are workspaces, and the beta Service Accounts endpoints of the Claude API handle both jobs on a single path beneath the service account's ID.

```
POST /v1/organizations/service_accounts/{service_account_id}/workspaces
GET  /v1/organizations/service_accounts/{service_account_id}/workspaces
```

The **POST** request adds a workspace to the service account, and the **GET** request lists the workspaces that the service account has. Adding and listing share one authentication rule: an OAuth access token with the `org:admin` scope is required, and an Admin API key is not accepted. That token comes from `ant auth login --scope org:admin` or a workload identity federation rule.